Bids from suppliers can be read from pasted text, spreadsheets, PDFs or supplier emails in Microsoft 365, where access is read-only. Where a sourcing event stands is known from a buyer-pasted table or from the Open work page's `## Sourcing events` block. The plant's standard terms and quality clauses sit in `## Plant context`, filled in during the `onboarding` skill, and its `### Approved suppliers` subsection lists approved suppliers by commodity. These are inputs to the `supplier-quote-request` skill in Claude for Manufacturing.